**Once the sessions are done and I'm staring at a pile of notes, what techniques does the user-research skill in Anthropic's Design plugin offer for making sense of them?**

Four techniques make up the analysis framework of the user-research skill, which belongs to the Design plugin in Anthropic's knowledge-work-plugins repository. Affinity mapping groups observations into themes. An impact/effort matrix is used to prioritize findings. Journey mapping visualizes the user experience over time. Jobs to be done is described as a way to "Understand what users are hiring your product to do". For a pile of raw notes, affinity mapping is the technique aimed at sorting them into themes, and the impact/effort matrix is the one aimed at deciding which findings come first.